Picture a chat tool built on Claude Fable 5.2 that lets a user go back and fix a typo in a message from several turns ago. That change counts as editing an earlier turn, and its consequence is that thinking blocks become invalid. Claude Platform covers this behavior under the name preserved thinking, and developers working with `claude-fable-5-2` need to account for it.